The Base44 plugin, which is for building and deploying Base44 full-stack apps, appears in the Claude plugin marketplace with the developer tier "Verified". The marketplace explains that tier as follows: "Verified plugins come from developers whose identity Anthropic has verified." The label on the Base44 listing is thus a statement about the identity of the plugin's developer.